A developer building a research agent for a consulting firm is writing internal notes on the data connection his team plans to add. He wants to record how many callable functions it offers and how to recognize them among the agent's other tools.

Crunchbase MCP, Crunchbase's private market data listing in the Claude marketplace, exposes 16 tools. Every name begins with the prefix `cb_`, which makes them easy to pick out. Six of them share the longer prefix `cb_expert`:

```
cb_expert_build_search
cb_expert_query_answer
cb_expert_query_domain
cb_expert_resolve_entity
cb_expert_submit_feedback
cb_expert_submit_search_feedback
```

Two of these six have feedback in their names, `cb_expert_submit_feedback` and `cb_expert_submit_search_feedback`, so his notes should keep them distinct. The remaining ten tools in Crunchbase MCP are four `cb_list` tools and six others outside both groups.